**Can I bump `@anthropic-ai/sdk` to 1.0.0 today and deal with `@anthropic-ai/foundry-sdk` later?**

I like small pull requests, and the Foundry package seems independent of the core TypeScript SDK.

**Answer:** They're tied together, so do both at once. Releases of `@anthropic-ai/foundry-sdk` before v1 require an `@anthropic-ai/sdk` version below 1. Upgrade only the core package, and your package manager will satisfy that requirement by installing a second, older copy of `@anthropic-ai/sdk`. The v1 Foundry package needs v1 of the core SDK, the first to use Claude API version `2026-10-21`.

Four sibling packages follow the same rule: `@anthropic-ai/bedrock-sdk`, `@anthropic-ai/vertex-sdk`, `@anthropic-ai/aws-sdk` and `@anthropic-ai/google-cloud-sdk`. On Amazon Bedrock, calls to Claude 4.6 or lower models are the exception and should keep today's SDK version.